# Decision guide: git access or organization sync for a private Claude Code marketplace

A private plugin marketplace kept in a git repository can reach Claude Code users in two ways. The main difference is whose access to the repository is used.

**Option A: users run `/plugin marketplace add`.** Each add, install or update runs `git` on the user's own machine, with interactive prompts disabled. Authentication comes only from credentials already present there. You cannot supply a token centrally: Claude Code carries no git token, and `marketplace.json` offers no field to hold one. When the host is GitHub Enterprise Server, every user's machine needs git access to that host.

**Option B: organization sync.** Team and Enterprise plans can distribute the marketplace from the Marketplaces tab or page in Organization settings on claude.ai. The repository is read through the GitHub or GitLab connection that the organization has on claude.ai, which leaves users' git credentials out of the picture.

Option B places more conditions on the repository:

* On github.com and gitlab.com, the marketplace repository must be private or internal.
* Only some plugin source types are accepted.
* A plugin with a top-level `bin/` directory is rejected, while the rest of the marketplace syncs. The message starts with `Plugin contains a top-level bin/ directory`. Put executables somewhere else, such as `scripts/`, and point hooks or MCP server configs at `${CLAUDE_PLUGIN_ROOT}/scripts/<name>`.

**Choosing.** Option A fits when users already hold working git credentials for the host, or when the organization is not on a Team or Enterprise plan. Option B fits a Team or Enterprise organization that would rather not depend on each machine's git setup and whose repository meets the three conditions.